**Q: I use Code Mode in Claude Code a lot. What got better there in 2.1.332?**

Claude Code 2.1.332 improved Code Mode in three areas.

- **Resuming:** when a session resumes, Claude is told up front that its earlier script variables are gone.
- **Worktrees and artifacts:** Claude confirms before discarding worktree changes, reads artifact files before publishing them, and updates an existing artifact instead of creating a second one.
- **Tool search:** long descriptions of MCP tools are shown whole where they fit. The changelog gives the reason, which is that a cut description could lead to wrong calls.